**I just want tokens and spend**

*I don't care about commits or active users. I only need to know how many tokens we're using and what it costs. Which Claude API gives me that, and does it matter whether we're a Console or an Enterprise org?*

Use the Usage and Cost Analytics API. It's the API for token usage and cost data, and it serves Claude Console organizations and Claude Enterprise organizations alike, so either type points you to the same API.

The two product analytics APIs focus on different questions. The Claude Code Analytics API covers daily Claude Code productivity per user, and the Claude Enterprise Analytics API covers engagement and adoption across Claude products. If your Enterprise organization already has an Analytics API key with the `read:analytics` scope, that key also works with the Usage and Cost Analytics API.